While planning a Model Context Protocol (MCP) server for his company's internal tools, Darnell reaches the question of how its messages will be carried. He has been collecting scattered forum answers and wants to study the options in one place before he commits.

Claude Academy's course "Model Context Protocol: Advanced Topics" teaches two MCP transports: STDIO and StreamableHTTP. STDIO gets a single lesson, "The STDIO transport". StreamableHTTP gets three: "The StreamableHTTP transport", "StreamableHTTP in depth", and "State and the StreamableHTTP transport", the last of which deals with state.

All four lessons sit in the course's "Transports and communication" section. Darnell can take the STDIO lesson first and then the three StreamableHTTP lessons in order. For his questions about state, the final one is the lesson to open.